**Q: How do I represent a customer in the Claude API when they're applying for ZDR? And what's the type field called in Go?**

Create one user profile for each end customer, with `access_type` set to `application`, which is the default value. Then attribute every request for that customer with the user profile's ID. This applies when end customers apply to Anthropic for zero data retention (ZDR) through you on Claude Platform. In the Go SDK the field is `AccessType`, and the C# SDK uses the same spelling. The Java and PHP SDKs call it `accessType`, and the CLI takes the flag `--access-type`.